**How much can I lean on what Claude for Financial Advisors produces? Could a brief from it be the whole basis for a decision?**

It cannot. Anthropic's disclosure for the plugin says outputs must be independently reviewed and may not be relied upon as the sole basis for any investment, trading, lending, underwriting, compliance, supervisory or customer-related decision. It warns that outputs are generated by AI in response to user prompts and may contain errors, omissions, inaccuracies, or incomplete or outdated information. No output counts as investment, legal, tax, accounting, regulatory, compliance or other professional advice. Nor is any output a recommendation, a suitability or fiduciary determination, a credit or underwriting decision, or an offer or solicitation to engage in a transaction or strategy.